**Part of an answer came through, then the stream failed**

A chat app shows Claude's reply as it arrives, and the Claude API has already returned status 200. Partway through, an error appears. Code that inspects only the HTTP status will miss it, since failures at this stage fall outside the standard status-code mechanisms. No automatic second attempt comes from the Claude SDK, which leaves catching the failure to your own code. This case is an error in a stream over server-sent events (SSE), delivered as an error event.